**devexpress-xaf-controllers**

`devexpress-xaf-controllers` is the skill in Dx Xaf, a Claude marketplace plugin for DevExpress XAF (eXpressApp Framework), that covers XAF Controllers and Actions. These are used to implement UI logic and user interaction. The skill's description names `ViewController`, `ObjectViewController<ViewType,ObjectType>`, and `WindowController`, along with lifecycle stages such as `Activated` and `Deactivated`.